**Does the Gabbiere plugin bundle several components? I assumed it came with a whole set of pieces.**

No, only one component is listed. Under "What's included", the Claude marketplace listing for Gabbiere names a single item, `register.tsx`, and labels its type as Hook. Nothing else appears under that heading. Gabbiere is made by GLP Labs, whose plugin carries the tagline "What the AI is doing, in plain words, under every action", and the `register.tsx` hook is the whole of its listed contents.